**Can users of Claude Desktop on 3P back up their data to a file? I turned on the export key and nothing happened.**

Yes, but two keys are involved. In Claude Desktop on third-party (3P), both live under `claudeAiImport`. The `exportEnabled` key lets users export their data to a zip file in any location where they can save files, and it has effect only when `enabled` under `claudeAiImport` is on as well. Check that `enabled` is set.

Before you roll it out, know that the zip file has no encryption. Any password or API key written into the exported content, such as a session or project file, is copied exactly as it is. Tell users to keep the file private and delete every copy once they no longer need it.